**Decision guide: letting a defensive agent act**

Anthropic's Zero Trust for AI agents guide describes defensive agents in Agentic SOAR, the adaptive form of Security Orchestration, Automation, and Response. The questions below draw on its recommendations for deciding how much such an agent may do.

**Which actions are candidates?** For suspicious traffic or behavior, the guide says responses could include session termination, credential revocation, automated quarantine or isolation at the network or system level, and dynamic access control adjustments at the user or resource level. Each would run through identity-based isolation and short-lived-credential infrastructure.

**Can the agent's integrity be verified?** If it is compromised, the attacker gains powerful capabilities. The guide therefore calls for hardened environments with strong integrity verification.

**Is the action bounded?** Least privilege applies even to trusted defensive systems. Scope automated response capabilities to specific actions with clear boundaries.

**Will a person find out?** Automated responses should generate alerts for human review, so that humans remain informed and in control.

**Is the response high-impact?** If so, it should require human approval. That holds even when an automated system has recommended it.

**Can a person authorize containment quickly?** Slow approval is a hazard too. The guide calls a two-week change-approval cycle for production patches a security risk in itself and extends the point to emergency containment, such as blocking a network path, rotating a credential or taking a service offline. Decide ahead of time who may authorize these, how quickly, and on what evidence, then practice that path so it is not improvised mid-incident.